**Q: Cleaning up old flags in our Python code. Fallback credit is generally available by now, so the `betas` line can go?**

Keep it. Fallback credit, the Messages API feature that cuts the cost of retrying a refused request on another Claude model, is in beta. It needs `fallback-credit-2026-07-01` on two calls: the original request and the retry that carries the token from the refusal. In the Python SDK, both calls use `client.beta.messages.create`:

```python
client = anthropic.Anthropic()

response = client.beta.messages.create(
    model="claude-opus-5-5",
    max_tokens=1024,
    cache_control={"type": "ephemeral"},
    messages=[{"role": "user", "content": "How do I prevent buffer overflows in C?"}],
    betas=["fallback-credit-2026-07-01"],
)
```

A shared helper function for both requests keeps the beta from being left off either one.